Five steps make up one workflow for drafting sell-side M&A correspondence. It opens by settling which type of letter is needed and closes by producing the output. The three steps between them draft, in order, the initial process letter or IOI (indication of interest) instructions, the final bid or second round letter, and the management meeting invitation. This sequence comes from process-letter, a skill in the Investment Banking plugin of Anthropic's anthropics/financial-services repository.